**Exclusions from the srt Windows profile read grant**

The profile read grant in Anthropic Sandbox Runtime (srt), part of its alpha Windows support, lets sandboxed commands read parts of the user's Windows profile. It has two kinds of exclusions. Protected paths are the first kind: they hold credentials, keys or tokens, are never granted, and are denied explicitly to the sandbox group. The second kind is a location left ungranted but not closed, namely `%LOCALAPPDATA%\Temp`, which the grant does not make readable but also does not deny.